**Q: I edited a prompt in the re:Invent 2025 long-horizon coding agent demo. What do I have to do before the running agent picks it up?**

In the archived `riv2025-long-horizon-coding-agent-demo` repository, a change to code or prompts requires rebuilding and pushing the Docker image, then updating the runtime. Get the ECR URI (the image registry address) with `make show-config`, log Docker in, build for `linux/arm64`, and push:

```bash
make show-config
aws ecr get-login-password --region us-east-1 | docker login --username AWS --password-stdin <ECR_URI>
docker build --platform linux/arm64 -t <ECR_URI>:latest .
docker push <ECR_URI>:latest
make update-runtime-env
make get-runtime
```

`make update-runtime-env` makes the runtime pick up the new image and env vars. Check `make get-runtime` until it shows `"status": "READY"`, which takes about 15-20 seconds.